A 38% improvement in how often developers accept AI suggestions is the result claimed for work on codebase understanding at one Claude customer. The cause given was understanding the codebase and making that technology better over time. The claim comes from Jeff Wang of Windsurf, the company behind an AI-native IDE and the Cascade coding agent, as quoted in an Anthropic customer case study.